**Rollup rules in the TRES Finance plugin: discovery and review**

Two skills in the TRES Finance plugin for Claude Code deal with rollup rules, which are filter-based rules applied to sub-transactions. One skill proposes rules, and the other measures what a rule would touch.

Discovery belongs to `tres-rollup-rules`, and it starts from data. The skill groups sub-transactions along four dimensions (wallet, asset, platform, direction) and then drills into discriminating filters. Each resulting candidate is checked against real transactions through the `tres-rollup-review` gate. The user sees an HTML report and a numbered proposal table, and the approved rules are created, open-ended by default. Listing and deleting rollup rules are also part of this skill, done via the TRES MCP GraphQL API.

Review belongs to `tres-rollup-review`. Using `subTransactionRollupRulePreview`, it calculates a rule's exact sub-transaction impact with every filter applied. It raises three kinds of flags: zero-match, overlap and config problems. The skill has two modes. Invoked by `tres-rollup-rules`, it is a quality gate that runs before rules are created. Run standalone, it reviews submitted or existing PENDING rollup rules.

GraphQL access to TRES data comes from the MCP server that ships with the plugin, located at `https://ai.tres.finance/mcp`. For querying and mutating TRES data, that server exposes the tools `get_schema_summary`, `introspect`, `build_query`, `validate_query`, `execute` and `get_viewer`.